**The organization tag and key type in Azure Key Vault**

The organization tag has to be on the current version of an Azure Key Vault key for it to pass Anthropic's verification as a customer-managed encryption key (CMEK). The key must also be of a supported type, and an AES key must be no shorter than 256 bits. For an unsupported type or an AES key below that length, create a key of a supported type and add that one instead.